A platform architect must add file generation to a product without creating a second route for AI traffic that her team would have to monitor and maintain.

Box solved this by changing as little as possible when it integrated Anthropic's Skills API into the Box Agent, according to Anthropic's Box case study. Box already routes all large language model (LLM) requests through a production gateway that handles logging, request counting and access control. The team ran document generation through that same gateway and added exactly two data paths: file upload on the way in and file download on the way out. Darryl Sladden, Staff Product Manager for AI at Box, said: "Everything else: the same file versioning, the same ownership. The only difference we have to talk about is those two paths."